No quarterly reporting, no deliverables tracking and no formal decision authority: these are the three ways an MCP Interest Group's requirements are lighter than a Working Group's. The two group types serve different purposes, but each needs leaders, meeting rules, communication channels and a path for escalation. That common ground is the reason a single Model Context Protocol proposal governs both of them, the Final process proposal SEP-2149 (MCP Group Governance and Charter Template), created on 2025-01-15.